Claude Mythos Preview is a gated research preview intended for defensive cybersecurity work. Anthropic announced its availability on April 7, 2026 as part of Project Glasswing. As announced, access to Claude Mythos Preview is invitation-only, which means that a developer or organization needs an invitation before being able to use it.